Most questions to a pet-sitting marketplace's assistant need only the company's own booking function; occasionally Claude also reads a web page about a breed. The team has sketched two branches, one for each case, and wants to know whether both are needed.

One branch is enough on the Claude API. Code written for a mixed turn, where a server tool run by Anthropic and a client tool run by the app are called together, is also correct for a turn with only client `tool_use` blocks. Both stop with `stop_reason` `tool_use`. In each case the app builds a `tool_result` for every `tool_use` block and sends the response back as an `assistant` message, then a user message containing only those results, with the same `tools`. If a web fetch was deferred, its result opens the next response.